The unit of a limit on a Claude API task, whether seconds, calls or tokens, should match the problem being solved. Seconds are the unit when a user is waiting, for example through a task timeout. Calls are the unit when loops are the risk, for example through a cap on calls per task. Tokens are the unit when replies run long, for example through `max_tokens` or a task budget.